**I put everything my Claude agent remembers into one big Markdown notes file, test results included. Fine?**

Split it by kind of information. Test results and task status are structured data, so track them in JSON or another structured format. That makes the schema requirements explicit to Claude. An entry in a `tests.json` file might look like this:

```json
{ "id": 2, "name": "user_management", "status": "failing" }
```

Your notes file still has a role. Unstructured, freeform text works well for general progress and context, such as what was fixed in a session and what to look at next. A plain `progress.txt` is enough for that part, and it needs no schema.